A server that wants one of an MCP event subscription's arguments copied into an HTTP header can mark the matching property in the event type's `inputSchema`, the schema of valid arguments. Marking is optional (a MAY), and tools work the same way. In SEP-3415, the Final Events extension proposal of 2026-10-05 for Model Context Protocol revision `2026-07-28` onward, the annotation used for this is `x-mcp-header`.